`dealstage`, `pipeline` and `hubspot_owner_id` are HubSpot deal properties that the `crm-autopilot` skill in Anthropic's Small Business plugin is told never to write during cleanup. The same prohibition covers any custom property on the deal. The skill's reference file, `hubspot-fields.md`, gives the reason in a few words: "Those are owner-managed."